A nightly job that edits encryption key records in a Claude organization sometimes fails, and its log shows nothing but "400" or "403". The developer on call cannot tell one cause from another and has started matching on message text.

A dedicated field is available instead. The Claude API's beta Update External Key endpoint, `POST /v1/organizations/external_keys/{external_key_id}`, which partially updates an organization's CMEK external key config, has two specific error codes. Each appears as the value of `error.details.error_code` in the response body:

- `external_key_in_workspace_policy`, with HTTP status 400
- `sandbox_egress_restricted`, with HTTP status 403

The job should log `error.details.error_code` alongside the status and branch on that value. It still needs a fallback path, because this endpoint, like any Claude API method, can also return the general HTTP errors.